The toolbar that floats over a selection in Claude Design is there only while the properties panel is closed. F6, the key that moves between the editor's areas, reaches it. Inside the toolbar, the arrow keys move between its controls, and Tab also reaches each control. Home moves to the first control and End to the last. Escape goes back to the canvas with your selection kept.